**What can Vital Care Finder compare providers on?**

Vital Care Finder, a doctor-search plugin in the Claude marketplace, compares nearby US providers on seven kinds of information: distance, ratings, areas of clinical focus, insurance match, relative cost indicators, experience, and location details. Two of these deserve care when you read them. The listing describes the cost information as "relative cost indicators". The insurance match is also not a promise of coverage, because the plugin does not guarantee insurance coverage and its listing tells users to confirm network status and benefits with the provider and the insurer.